**`cowork-readiness-check` on Linux**

`cowork-readiness-check` is the Linux file of the Claude Desktop readiness check, a standalone program that tests whether a device can run Claude's virtual machine. Claude Desktop on Linux is in beta. Open a terminal, change to the folder that holds the downloaded file, and run this line without `sudo`:

```bash
chmod +x cowork-readiness-check && ./cowork-readiness-check
```

The first command makes the file executable and the second runs it. When the device is ready, the output is `Result: SUPPORTED`.